**Gradle line for Anthropic's Java client?**

Add this dependency to install version 3.27.0 of the Anthropic Java SDK, the library for calling the Claude API from Java:

```kotlin
implementation("com.anthropic:anthropic-java:3.27.0")
```

The coordinate has three parts. The group is `com.anthropic`, the artifact is `anthropic-java`, and the version is `3.27.0`. That artifact provides `AnthropicOkHttpClient`, the class you use to create a client, and the library needs Java 8 or later. Cloud platform integrations and the client-side MCP helpers are not included in this one line. They are separate add-on artifacts that you declare next to it at the same version.